A self-hosted Claude Managed Agents server that won't start after an edit to its risk detection (session review) settings may have hit one of three conditions. The server might be configured for several tenants. Its `mail` section might supply `mail.username` without the password, or the password without `mail.username`. Or `risk_detection.retention_age` might be shorter than `672h`. Each of these blocks startup when you've explicitly set `risk_detection.serve` to `true`.